A user working in Claude Code may want to add Timebase Historian, set it up or sign in to it, or may already have a connection to it that has stopped working. Claude Code reaches this time series historian through a Timebase Historian MCP server, where MCP stands for Model Context Protocol. Establishing that link and repairing a broken one both fall to the skill named `connect` in the Timebase Historian plugin on the Claude marketplace.